After several evenings of writing, a solutions architect finds that her main instruction file for a new Zoom skill has grown to about 700 lines. She has also started nesting folders inside folders to hold the overflow, and she suspects both are too much.

The skill format guidelines in the Zoom plugin's CONTRIBUTING.md (`partner-built/zoom-plugin` in anthropics/knowledge-work-plugins) set two limits. SKILL.md, the entrypoint file of each skill directory, should stay under 500 lines, with details moved to `references/`. The directory tree should have at most 3 levels, in this shape:

```
skill/references/file.md
```

She moves the longer material into markdown files placed directly in `references/` until SKILL.md is below 500 lines, and flattens any deeper subfolders. The same guide says each new `.md` file should be linked from a parent, index or `SKILL.md` file, so she links the moved files from SKILL.md.